**Q: I'm drafting the project plan for hosting Claude's EFS bucket on Google Cloud. Does creating the bucket go on line one?**

Put a policy review on line one. Customer-owned storage for Enterprise Frontier Safeguards (EFS, in beta) keeps a workspace's Sealed Safety Data in a bucket in your own cloud account. On Google Cloud Storage, a Terraform setup file from the Claude Console builds that bucket, and step 1 is confirming that your Google Cloud organization's policies permit two things: the file creating its resources, and the file granting Anthropic access to the bucket.

In practice, that means allowing the required service accounts if domain-restricted sharing is on, then checking the constraints on keys, locations, soft delete and retention, plus any perimeter, IP filter or deny policy. Creating and testing the bucket is step 2.